**Long-lived poller or single work item**

A self-hosted worker for Anthropic managed agents can take two shapes. When another process has already claimed a work item, `.handle_item()` services just that item, taking its settings from the `ANTHROPIC_*` env vars. When you run your own poller process, `.run()` keeps going: it polls, prepares the workdir, downloads the session agent's skills, executes tools while heartbeating the lease, force-stops on exit and repeats. On a client built as `AsyncAnthropic(auth_token=environment_key)`, that looks like:

```python
await client.beta.environments.work.worker(
    environment_id=os.environ["ANTHROPIC_ENVIRONMENT_ID"],
    environment_key=environment_key,
    workdir="/workspace",
).run()
```

Both methods belong to the Python SDK's `client.beta.environments.work.worker(...)`.